# Worked example: four laptops, one Google Doc

A shopper opens pages for a Dell XPS 15, a MacBook Pro 14", a Lenovo ThinkPad X1 Carbon and an HP Spectre x360, then asks Claude in Chrome (Claude's browser extension) for a comparison. The request lists six priorities: processor, RAM, storage, screen size, battery life and weight. Stating them first keeps the table narrow, because Claude otherwise gathers every spec it comes across.

**Reconciling the pages.** The four sites did not agree on wording. Dell labeled RAM as "Memory", and HP had placed it in a "Tech Specs" accordion. Lenovo advertised "up to 15 hours" of battery while HP quoted "12 hrs mixed use". Claude extracted the hidden value, matched the labels and turned the battery claims into comparable estimates.

**The result.** Claude created a Google Doc with the winner of each row highlighted. Three of the rows from this illustrative run:

| Spec | Dell | MacBook | ThinkPad | HP | Winner |
|---|---|---|---|---|---|
| RAM | 16 GB | 18 GB | 16 GB | 16 GB | MacBook |
| Battery | 13 hours | 17 hours | 15 hours | 12 hours | MacBook |
| Weight | 4.2 lbs | 3.4 lbs | 2.48 lbs | 3.01 lbs | ThinkPad |

**The recommendation.** Along with the table came a short verdict: the ThinkPad for portability, and the MacBook for the best performance and battery regardless of price.

**The next check.** Manufacturer battery figures are often optimistic, so Claude offered to pull real-world battery tests from reviews. The shopper could also ask it to scan buyer reviews of the MacBook and summarize the usual praise and complaints.